**`BetaManagedAgentsSessionThreadUsage`**

`BetaManagedAgentsSessionThreadUsage` is the Managed Agents object that holds token usage for a session thread in the Claude API's beta sessions API. It is described as "Cumulative token usage for a session thread across all turns." The usage is therefore a total over every turn of the thread, not a count for one turn, and its scope is a single thread within a session.